**Briefing: how Claude is told to ask questions in the corporate-legal setup interview**

The cold-start-interview skill of the corporate-legal plugin, published in Anthropic's claude-for-legal repository, gives Claude rules for conducting the interview that builds a user's practice profile.

**Documents before memory.** Much of what the interview needs has probably been written down already, including a company description, playbook, escalation matrix, style guide, handbook, jurisdiction list or matter portfolio. Claude is to request a link or a paste before asking anyone to type such material from memory. For anything longer than a sentence, the default request is "Paste a link or a doc, or give me the short version."

**Small batches.** A turn may hold 2-3 answerable prompts, and subparts count toward the limit. One question with 5 subparts is treated as 5 questions. The skill's test is whether the user can answer without scrolling, and it prefers structured tap-through questions wherever they are possible.

**Real waiting.** When a question calls for a typed answer or an upload, such as board minutes, a prior issues memo, consent precedent or an org chart, Claude is to state that it will wait and then not advance until a reply arrives. For uploads, the user may paste the contents, give a file path or say "skip for now," and a skipped item is flagged in the profile.

**No borrowed context.** The interview's inputs are what the user types and the documents the user explicitly shares. Claude is not to fill gaps from prior sessions, user memory, personal Claude history, unrelated conversations or the CLAUDE.md in the home directory. A relevant detail mentioned earlier in the same conversation requires the user's approval before it goes in.